**One call that keeps customers apart**

Nadia is launching a scheduling agent for independent gyms and wants all of them in one container without sharing files, settings or remembered notes. The Claude Agent SDK combines four options for this: `cwd` gives each tenant a working directory, empty setting sources skip user, project and local settings, `CLAUDE_CONFIG_DIR` separates the global config, and `CLAUDE_CODE_DISABLE_AUTO_MEMORY` turns off auto memory.

```typescript
query({
  prompt,
  options: {
    cwd: tenantDir,
    settingSources: [],
    env: {
      ...process.env,
      CLAUDE_CONFIG_DIR: configDir,
      CLAUDE_CODE_DISABLE_AUTO_MEMORY: "1",
    },
  },
})
```

```python
query(
    prompt=prompt,
    options=ClaudeAgentOptions(
        cwd=tenant_dir,
        setting_sources=[],
        env={
            "CLAUDE_CONFIG_DIR": config_dir,
            "CLAUDE_CODE_DISABLE_AUTO_MEMORY": "1",
        },
    ),
)
```

TypeScript spreads `...process.env` because `env` replaces the environment there, while Python merges it. Both directories must be unreadable by other gyms. Per-tenant egress rules, and per-tenant storage for any `SessionStore`, are separate steps.